Kwame's dashboard shows a spinner while Claude is writing a report. He currently hides it after a couple of quiet seconds, guessing that the output has ended, and the guess is sometimes wrong.

Explicit signals exist on the `MessageStream` that `client.messages.stream()` yields in the Anthropic Python SDK. The `content_block_stop` event fires when a full ContentBlock object has been accumulated, and the block is available as `event.content_block`. The `message_stop` event fires when a full Message object has been accumulated, and the message is available as `event.message`.

```python
async for event in stream:
    if event.type == "content_block_stop":
        print("block finished:", event.content_block)
    elif event.type == "message_stop":
        print("message finished:", event.message)
```

Kwame can process each finished block on the first event and hide the spinner on the second, with no timer involved.